The `speed` field enables fast mode, Claude's faster inference configuration, and its location varies by product. In Managed Agents, `speed: "fast"` goes on the agent's model object. In the Messages API, it goes on the request, as in this Python SDK call:

```python
client = anthropic.Anthropic()

response = client.messages.create(
    model="claude-opus-5-5",
    max_tokens=1024,
    speed="fast",
    messages=[{"role": "user", "content": "Hello"}],
)
```

Microsoft Foundry is the exception for the Messages API: leave `speed` out and call a deployment of the fast mode model.